School timetables are hard, so the developer of a scheduling assistant let Claude reason before answering. Since then, each follow-up from an administrator stores the conversation from scratch. The developer compared outgoing requests, found the shared part unchanged, and now suspects a bug in the comparison script.

The script may be fine. On the Claude API, when thinking is enabled on a model that strips thinking blocks from prior turns, the prompt cache is invalidated on the server side. Neither a payload diff nor cache diagnostics, the opt-in comparison of consecutive requests available on some platforms, can localize that cause. The visible symptom is `cache_creation_input_tokens` near the full conversation size on every request.

The check comes from the configuration: is thinking enabled, and is the model in use one that strips prior-turn thinking blocks? This cause applies only when both are true.